**One claim check that stays in your own code**

Of the four claims that decide whether a Sign in with Claude (beta) ID token is accepted, one is measured against a value generated for that particular sign-in. The back end made it up, for example with `secrets.token_urlsafe(32)` in Python, and saved it before redirecting the browser to `auth.claude.com`. After the JWT library has done its work, the developer's code reads the saved value and compares it with the token's copy. A mismatch means rejection. The claim in question is `nonce`.